An unfamiliar certificate entry has an aquarium's systems developer ready to have it revoked. A credential for the water-quality integration leaked yesterday, the software hasn't been updated in a while, and removing anything unrecognized seems like the safe move.

Look at the release first. The integration is a research preview MCP tunnel in Claude Enterprise, connecting Claude to the aquarium's MCP servers, and its page says "Use connect tokens for this tunnel." For a tunnel with that banner or a **Beta token**, a release before 3.0.0 changes who does the check: ask the Anthropic account team for it, and revoke no certificate until then.

Revoking has an immediate cost. When a certificate authority (CA) is revoked, requests fail at once on any install that still uses it, until an Owner adds it again or it is replaced. A CA whose key could be exposed is never added again.